**Q: I assumed that MCP elicitation forces my server to remember each user between requests. Is that true?**

Not under the 2026-07-28 Model Context Protocol (MCP) specification. With the multi round-trip requests mechanism, where the server answers with an `InputRequiredResult` and the client retries the original request with the user's response, elicitation does not require the server to maintain state about users.

If your server does store state, obligations follow. It MUST securely associate that state with individual users, following the guidelines in MCP's security best practices, and the storage MUST be protected against unauthorized access. One case does call for a stateful server: obtaining third-party tokens through URL mode elicitation, because the server has to store and manage those tokens.